**A Claude Code hook exited 0 but its decision was ignored**

If a hook finishes with exit 0, its intended denial has no effect, and a parse or validation message shows under `<hook name> hook failed`, Claude Code rejected the JSON it printed. Unparseable or schema-failing output makes the run a non-blocking error on events like `PreToolUse`, with exit 0 or any other code except 2. The action therefore continues without those fields, apart from hooks whose failure blocks it, such as ones with `onFailure` set to `"block"`. Use that message to correct the script's stdout.